**`BetaManagedAgentsBedrockAgent` as a return type**

`BetaManagedAgentsBedrockAgent` is the object type that describes a Claude Managed Agents `agent` on Amazon Bedrock. It is what the beta Archive Agent endpoint, `POST /anthropic/v1/agents/{agent_id}/archive`, returns, with HTTP status 200. The sample of that JSON object carries `"type": "agent"` along with fields such as `id`, `name`, `model`, `tools` and `archived_at`.